Two IDs, a project ID and a workspace ID, have to reach the `ant` CLI for calls to Claude Models on Google Cloud (Anthropic managed). They can be passed as `--google-cloud-project` and `--google-cloud-workspace-id`, or set in the environment as `ANTHROPIC_GOOGLE_CLOUD_PROJECT` and `ANTHROPIC_GOOGLE_CLOUD_WORKSPACE_ID`. Whether they are in use shows in a row labeled `Google Cloud`, which should be marked `(active)`. That row is printed by `ant auth status`, and anyone who chose the flag route repeats those flags when running it.